A self-hosted Claude Managed Agents server is the Managed Agents service as you run it, backed by its own database. It exposes the same API as the hosted service that Anthropic operates. As a result, your applications and scripts reach it with the SDK or the `ant` CLI. The general Managed Agents documentation applies to it too, apart from exceptions, since certain features exist only on the hosted service.